The changelog of a chess commentary engine mentions several Claude Opus versions over its lifetime. Its author attached one generic reference to every entry and now wants each entry to lead to material about the exact version named.

Anthropic publishes system cards, the detailed documentation of Claude models, and five Claude Opus 4.x versions each have an individual one:

- Claude Opus 4.1: https://www.anthropic.com/claude-opus-4-1-system-card
- Claude Opus 4.5: https://www.anthropic.com/claude-opus-4-5-system-card
- Claude Opus 4.6: https://www.anthropic.com/claude-opus-4-6-system-card
- Claude Opus 4.7: https://www.anthropic.com/claude-opus-4-7-system-card
- Claude Opus 4.8: https://www.anthropic.com/claude-opus-4-8-system-card

In these addresses the dot in the version number is written as a hyphen, so Claude Opus 4.7 becomes `claude-opus-4-7`. The author matches each changelog entry to the card with the same version.